**Q: Apart from the MCP packages, what else goes at the top of a TypeScript MCP chatbot client? And how does my `.env` file get loaded?**

Three more imports and one call. The TypeScript "Build an MCP client" tutorial for the Model Context Protocol (TypeScript MCP SDK 2.0.0 or higher) puts these in `index.ts`:

```typescript
import Anthropic from "@anthropic-ai/sdk";
import readline from "readline/promises";
import dotenv from "dotenv";

dotenv.config({ quiet: true }); // load environment variables from .env
```

`Anthropic` is the default import of `"@anthropic-ai/sdk"`, the SDK used to call Claude. Note that `readline` is imported from `"readline/promises"`, with the suffix. The call `dotenv.config({ quiet: true })` loads the environment variables stored in `.env`, which is how `ANTHROPIC_API_KEY` becomes available as `process.env.ANTHROPIC_API_KEY`.